**How should I word an adoption goal for our Claude Enterprise rollout? Right now I have "strong adoption soon."**

Rewrite it as a pace goal, which tells you month by month whether you're on the way to your rollout objective. A pace goal states which groups should be active by when, and what breadth (how many members use Claude) and depth (how much they rely on it) count as on track versus behind. It has to be concrete against a signal you can actually read. "Every granted group returning weekly within eight weeks" is a pace, while "good adoption soon" is a wish. Another workable version is every unit returning weekly by quarter's end, read monthly on active members by group.